Neither a new stream nor the event history is enough alone when a worker returns to a Claude Managed Agents session (beta). The stream lacks everything emitted before it opened, so the history has to supply those events. Opening the stream before listing the history lets it buffer in the meantime, and comparing event IDs removes live events that the list already contained. Sessions with async tools need one more action: reply to each call in the history that still awaits an answer. Together these steps make up reconnecting without missing events.